A QA analyst turns her usual 30-second test of an inventory MCP server into one with rising load levels. She leaves `--load-duration 30` in the command, expecting each level to last half a minute, and the MCP Inspector refuses to run it.

In a stepped or ramped Inspector run (`--load-steps` or `--load-ramp`), the length of each stage comes from `--load-step-duration`, in seconds, with a default of `10`. That flag bounds the stages, so `--load-duration` and `--load-requests` are both refused. She swaps the flag:

```bash
mcp-inspector --cli <server> --method tools/call --tool-name search \
  --tool-arg query=mcp --load --load-steps 10,25,50 --load-step-duration 30
```

Omitting `--load-step-duration` would give her 10 seconds per level. She also wondered whether the Inspector reconnects between levels. It does not: connections are opened once and serve every stage.